**Which directory does each step run in when the old Compose release has no key?**

*Mid-rollback of self-hosted Claude Managed Agents on Docker Compose, staring at `no encryption key is configured`. I have old and new directories and keep mixing them up.*

That message means that the old release lacks the encryption key you added during the upgrade. The steps alternate between directories:

1. New to old: copy the `CMA_STORE__CREDENTIALS_ENCRYPTION_KEY` line from the new `.env` into the old `.env`.
2. Old directory: run `docker compose down`.
3. New directory: run `docker compose up --build -d cma-server`, then run the `cma-server` binary's `reseal -config /etc/cma-server/config.yaml` command through `docker compose exec cma-server`.
4. Redeploy the old release.

Step 3 encrypts any remaining unencrypted secrets, which a server with a key can't use.